**`user.custom_tool_result` has three possible senders**

`user.custom_tool_result` answers a custom tool call in Claude Managed Agents, and despite the `user.` prefix, three parties can produce it when async tools are on. Your client sends it as the normal answer. The server writes one as an error result when it closes a call. A script can send one if its calls can use a credential that the API accepts for that. Its presence therefore proves no approval. A result seen before you send yours isn't yours, and the call ID doesn't reveal who wrote a later one.